To let Claude work with several pages that are already open in the browser, drag those tabs into the group set aside for it. A banner marks which tabs Claude is active in, and every tab inside can be read and worked on at the same time, without anyone switching between them. This designated tab group is a feature of Claude in Chrome, the extension for paid Claude plans, and it suits tasks like comparing products across sites.